Even a one-word test message fails. A developer building a board-game rules explainer has stripped her request to Claude Opus 5.6 down to the minimum, and the Claude API still returns a 400 every time.

When every request fails regardless of content, the organization's data-retention setting is a likely cause. An organization set to zero data retention (ZDR), or to retention below 30 days, gets a 400 on every request to Claude Fable 5, 5.1 and 5.2, Claude Mythos 5, 5.1 and 5.2, and Claude Opus 5.6, the last unless the organization is authorized. In that case the payload is fine, so rewriting it changes nothing.

She has two ways forward. She can switch to a model without the retention requirement, such as `claude-opus-5-5`, or choose to turn retention on.